A channel's sessions and memory in Claude Tag can be lost for good through a Terraform operation. When the resource that represents the channel is destroyed, the channel is removed from Claude Tag together with both, and there is no way to reverse it. The resource with this effect is `anthropic_beta_claude_tag_slack_channel`, part of the provider's support for the beta Claude Tag API, which only Claude Enterprise organizations can use.